**Guide: which route to Claude applies to which work at Capitec**

Capitec, the South African bank, adopted Claude across its whole business. The route depends on who or what is doing the work. This guide reflects the Claude customer case study on the bank.

**Is the user in HR, marketing or elsewhere in head office?** The product is Claude Enterprise.

**Is the user a developer?** Developers work in Claude Code, a coding agent, through Claude Enterprise.

**Is it one of Capitec's own servers?** Servers reach Claude through Amazon Bedrock. The agents that act when a client calls belong in this group.

**Does the work involve querying production data?** Guardrails apply. At the time of the case study, no model could reach a system that writes data, so Claude sends its queries to read replicas. Each one goes through a proxy, built and open-sourced by Capitec, that estimates the query's cost and turns away anything too expensive.

**Who decides which tool a person uses?** The person does. Capitec allowed staff to choose once its guardrails were in place. Engineers went for Claude Code, which many had requested ahead of the bank's rollout, and head office moved to Claude Enterprise the same way. "We don't tell people what tool they should use," said Group CIO Andrew Baker. "They just use it." On the engineers' choice he said, "From a software development perspective, Anthropic was way ahead," and, "The decision to use Claude wasn't even a decision."